`shared/evals/report/build-report.mjs` is used for a Claude API skill eval report under one condition: it sits next to `build-report-lite.mjs` in the extracted skill directory, shown as the "Base directory for this skill" when the skill loads. Otherwise the lite builder runs. The user's project is never searched for the full builder, no copy is placed in the project to run from, and a same-named file found elsewhere is not executed.